**`file_id` in Claude Messages API requests**

`file_id` is the field through which a Claude Messages API content block points to a file stored with the Files API. Its value is the `id` that the upload response returned. The block goes in the user message's `content` list, next to any text instruction. File references work on every model that supports the file's type. This Python example uploads a PDF and asks `claude-opus-5-6` for a summary:

```python
import anthropic

client = anthropic.Anthropic()
uploaded = client.files.upload(
    file=("document.pdf", open("/path/to/document.pdf", "rb"), "application/pdf"),
)
file_id = uploaded.id

response = client.messages.create(
    model="claude-opus-5-6",
    max_tokens=1024,
    messages=[{
        "role": "user",
        "content": [
            {"type": "text", "text": "Please summarize this document for me."},
            {"type": "document", "source": {"type": "file", "file_id": file_id}},
        ],
    }],
)
```